**Q: What's `transform_schema()` for? A colleague mentioned it while we were wiring up Claude structured outputs in Python.**

It is a helper in the Python `anthropic` package that prepares a schema for structured outputs, the Claude API feature that makes a response follow your JSON schema. Some schema constraints, such as `minimum`, aren't supported by the API. `transform_schema()` moves those constraints into the descriptions of the fields they belong to. Its input can be a raw JSON schema or a Pydantic model. Call it before the request, edit the returned schema if you need to, and then send the result as the `schema` value inside `output_config.format`.